**The GC AI plugin for Claude**

GC AI is a plugin listed in the Claude marketplace at claude.com/marketplace/plugins/gc-ai. It is built for people who keep a legal knowledge base in GC AI and want to work in it from Claude. The listing names three kinds of work: uploading documents, running review playbooks, and asking questions grounded in the user's own files. All of it is done "as you", in the listing's words, which means acting as the user.

Five items make up the plugin. One is a connector named Gc AI, which connects to app.gc.ai. The other four are ask, organize-matter, review-document and gc-ai-analyst.

Two of these items correspond directly to kinds of work in the plugin's description. Questions go through ask, which poses a legal question grounded in the user's GC AI knowledge base. The question can be put against specific documents, but that narrowing is optional. The listing recommends ask for legal research, for summarization, and for Q&A over the user's own files, playbooks and skills.

Playbook reviews go through review-document. A playbook in GC AI is what a document is reviewed against, and review-document takes one document or several, reviews them against a GC AI playbook, and summarizes the findings. According to the listing, it fits the moment when a user wants a contract or other document checked, redlined, or run through a review playbook. The two differ in their starting point: ask begins with a legal question, and review-document begins with a document and a playbook.